A manufacturer's internal maintenance-log assistant runs on Azure and calls Claude. The infrastructure team wants to limit which networks can reach the model endpoint, and the developer has been sketching a home-made gateway to filter traffic.

Claude in Microsoft Foundry offers a direct option: add the Foundry resource to a private network, meaning an Azure Virtual Network. This restricts network access to the resource. The step applies to the resource, which is the level of Foundry's hierarchy that contains security and billing configuration. Deployments, the model instances called through the API, are created inside that resource.

The step is optional and is available when a team wants network access narrowed. Microsoft's instructions for adding a resource to a private network are at https://learn.microsoft.com/en-us/azure/foundry/how-to/configure-private-link.